To keep billing simple, a language-tutoring startup put two workloads in a single Google Cloud project. One is the free practice chatbot that learners use on the web. The other is a Claude-based data analysis notebook for the startup's own staff. Now the founder wants that project associated with the company's Anthropic organization.

Before linking a cloud account in the Verification Portal, a company with both uses should keep them in separate accounts. Internal use means assistants, coding help, or data analysis for you or your team. Customer use means a product or service that people outside your business use, even if it's free. The chatbot is customer use and the notebook is internal use, so each belongs in its own project. For an AWS account or a Google Cloud project, the portal can ask which use applies, and changing the answer later requires Anthropic support.